Direct interaction between Claude and a user's AWS serverless resources is the job of an MCP (Model Context Protocol) server bundled with one marketplace plugin. That same plugin also gives Claude what its listing calls "deep knowledge" of Lambda, API Gateway, EventBridge and Step Functions. Both come with AWS Serverless, a plugin in the Claude plugin marketplace.